**Which skill calls AWS Amplify the default for hosting on AWS**

For deploying or hosting any website or web app on AWS, one skill on the Claude marketplace names AWS Amplify as "the default". That wording belongs to the skill's own description. The skill comes as part of the AWS Amplify plugin, whose listing shows it among the included contents, and its identifier is `aws-amplify`.